A startup builds a legal research assistant on Claude. Lawyers type questions however they like and read Claude's answers as written. The founders reason that a tool devoted to one profession is narrow by nature, so it should count as limited when they offer Enterprise Frontier Safeguards (EFS).

Covering a single field doesn't settle the classification. A promptable offering is one where end customers (your own customers) give open-ended instructions and get open-ended output. An assistant for one field, legal research included, remains promptable if end customers can ask in their own words and get Claude's answers as written.

This assistant is therefore promptable, and each end customer has to be eligible for EFS when first served with it. The same rule covers eligibility for zero data retention (ZDR) on certain models.